# Worked example: free space, but Claude Code still loses output

A developer on Linux runs a Claude Code version earlier than v2.1.309. A Bash command's result says `Command output was lost: the temp filesystem at /tmp/claude-501 is out of inodes`. That wording belongs to the older message set, which also included `... is full`, `Your disk quota is full on the filesystem with Claude Code's temp directory <dir> (EDQUOT)`, and `The filesystem with Claude Code's temp directory <dir>, or your disk quota on it, is full (ENOSPC)`. The current recovery steps cover these messages as well.

She checks the directory named in the message with two commands that work on macOS and Linux:

```bash
df -h /tmp/claude-501   # which volume, and how full
df -i /tmp/claude-501   # how many inodes are free
```

In her case space is available but few inodes are left. From v2.1.309 the line for an inode shortage begins `Nearly out of inodes:`. Every file occupies one inode whatever its size, so removing one huge archive frees just one. She deletes many small files on that volume instead and asks Claude to rerun the command.

Other messages would have changed the cleanup. With `Disk full: this computer's volume` or `disk is full (ENOSPC)`, any unneeded files on the volume would do. With `Disk quota used up:`, `disk quota is used up (EDQUOT)`, or `Disk full: a test write`, she would have to delete her own files, even with free space showing.

She could also have skipped deletion by restarting Claude Code with the environment variable `CLAUDE_CODE_TMPDIR` set to a directory on a volume with room, then having Claude retry.